**A connector re-lists its tools halfway through a session**

An agent on Claude Opus 5.5 is twenty turns in when a connector reports a new tool list. Because Opus 5.5 has preserved thinking, its earlier thinking blocks were signed against the original `tools`, and sending an altered list is an edit that the Claude API's check detects. The same trouble arises when a tool is learned mid-session or a definition changes under an unchanged name. An append-only form for all three exists under the beta `inline-tools-2026-09-15`, whose availability on your platform should be verified before use.